**Q: My coworker double-checks everything AI gives her and I check almost nothing. How much should a person actually trust it?**

It depends on the task. Claude Academy's AI Capabilities and Limitations course answers this with the idea of calibrated trust. The course describes four properties of AI and treats each as a continuum. Calibrated trust takes two steps: you locate your task on each of those continuums, and then you match your habits to where the task sits. Two kinds of habit get adjusted, namely verification (how you check the output) and context (what you give the AI to work with). Since different tasks can land in different places, you and your coworker would each set your checking task by task.